**A vendor pitched us Inference hooks, but our organization isn't on Claude Enterprise. Can we still use the feature, and who would have to configure it?**

Not without Claude Enterprise. Inference hooks, which have your organization's own AI security server approve or reject governed prompts before Claude runs inference, are available only to Claude Enterprise organizations.

Once you have an Enterprise organization, the person doing the setup needs the `organization:manage` permission in claude.ai. Two roles hold that permission: Owner and Primary owner. A member with any other role can't configure the hooks, so plan on involving one of those two role holders when the time comes.